# Comparison: Claude Opus 5.5 and Claude Opus 5, as Presented by Anthropic

Anthropic's on-demand webinar "Opus 5.5 for Work" sets Claude Opus 5.5 beside its predecessor, which the webinar page calls both "Opus 5" and "Opus 5.0." The table collects what Anthropic states about the newer model.

| Area | Anthropic's statement about Claude Opus 5.5 |
|---|---|
| Cost | It is about 40% cheaper than Opus 5 on typical workloads billed by token, usage credits included. |
| Communication | It communicates more naturally. |
| Work skills | It has model improvements in writing, analysis and collaboration. |

**Reading the cost figure.** As an illustration of the arithmetic, a typical token-billed workload that cost $100 on Claude Opus 5 would cost roughly $60 on Claude Opus 5.5. "Billed by token" means that charges follow the tokens a workload uses. Anthropic attaches the figure to typical workloads of that kind and gives it as an approximation.

**How the webinar treats the differences.** The gains of Opus 5.5 over Opus 5.0 are among the topics Anthropic lists, together with using Opus 5.5 as a "daily driver" (a model for regular daily work) and setting ambitious goals with Claude. The webinar also follows one real project with Claude Opus 5.5. That project starts by analyzing data, continues with a doc written alongside a teammate, and finishes with a presentation in slide format.